Reduce Latency, Models Overview and Cost Optimization are three Claude Platform documentation pages that each treat a different side of speed. Reduce Latency, at `https://platform.claude.com/docs/en/test-and-evaluate/strengthen-guardrails/reduce-latency.md`, lists ways to reduce latency and says how to measure it. Models Overview supplies comparative latency across Claude models. Cost Optimization explains how to tell the model that time matters and how to show it the elapsed time.